**About to estimate the most we could save from batching and caching on the Claude API. Anything to do before the arithmetic?**

Open the Pricing page first. What you're computing is a savings ceiling, the upper bound on what one cost lever could save, and it depends on pricing multipliers such as the cache write rates and the batch discount. Quoted values, for example 50% for batch, or cache writes at 1.25x by default and 2x for the 1-hour duration, are current only as of when they were written, so confirm each one before using it.

Pick up the cache-read rate for your model on the same visit, since it differs by model. The finished ceiling is a planning number; measured runs provide the actual result.